# The source-management skill in the Enterprise Search plugin

Enterprise Search is a plugin in Anthropic's GitHub repository anthropics/knowledge-work-plugins. It was designed primarily for Cowork, Anthropic's agentic desktop application, and it also works in Claude Code. One of its skills, `source-management`, looks after the connected MCP sources, meaning the workplace tools that Claude reaches through MCP servers when it searches. The skill has four jobs: detecting which sources are available, guiding users to connect new ones, ordering sources by priority, and staying aware of rate limits. Its front matter carries the setting `user-invocable: false`.

Detection relies on the list of available tools. Each source corresponds to a set of MCP tools, and the skill tells Claude to treat a source as connected and searchable when its tool prefix is available.

The skill names six categories of source with placeholders that begin with two tildes. `~~chat` supports searching messages and reading channels and threads. `~~email` supports searching messages and reading individual emails. `~~cloud storage` covers file search and fetching document contents. `~~project tracker` offers task search and typeahead search. `~~CRM` allows queries on records such as accounts, contacts and opportunities. `~~knowledge base` provides both semantic search and keyword search.

Availability is tracked throughout a session. The skill has Claude record whether each source is available, not connected, or rate limited. When Claude reports search results, it is also instructed to say which sources were searched, so that the user knows the scope of the answer.